Anyone who runs `npm` through a wrapper should check two things after updating to Claude Code 2.1.354: the wrapper must forward `NODE_OPTIONS`, and it must remain in the same folder. The npm version matters too, with 7 as the minimum. These requirements came with the 2.1.354 change to Claude Code plugins that are installed from npm.